**Repeating a key press up to 100 times in the Claude Messages API**

One hundred is the highest repeat count that a computer key press accepts in the Claude Messages API, and one is the lowest. Leaving `repeat` out gives the default of 1, a single press. The key or key combination itself goes in a string field called `text`. Both fields belong to the object `ComputerKeyInput`, the input of `ComputerKeyToolUseBlock`.

```json
{"text": "ctrl+s"}
```